A chief of staff at a small health-tech company has heard that other firms in her field let an AI assistant work alongside employees in chat. Before proposing anything similar, she wants named companies and concrete jobs to point to.

Anthropic published such examples on September 14, 2026, in an article titled "How healthcare organizations use Claude Tag." Claude Tag (beta) brings Claude into Slack as a teammate. The article described three companies, Insight Health, Tennr, and Medallion, that were building human-agent teams with it, meaning teams in which people and AI agents share the work. The tasks it named were triaging production alerts, maintaining internal tools, and answering questions about payer rules. She can match each of those three jobs against her own company's bottlenecks.